Mechanics at a car repair shop dictate notes after each job, and the shop's C# desktop tool needs them as work orders. A `WorkOrder` record already exists, and the developer would rather not write out the same fields again as a schema.

The Claude C# SDK supports structured outputs, which make Claude's response follow a schema, through the generic `Create<T>()` overload. A plain class or record goes in as `T`. The SDK derives a JSON schema from that type, transforms it, and parses each text block of the response back into the type.

```csharp
using Anthropic;
using Anthropic.Models.Messages;
using Anthropic.Services;

var client = new AnthropicClient();

var response = await client.Messages.Create<WorkOrder>(new MessageCreateParams
{
    Model = Model.ClaudeOpus5_6,
    MaxTokens = 1024,
    Messages = [
        new UserMessageParam { Content = "Replaced brake pads on the blue Civic, needs a follow-up." }
    ],
});

public record WorkOrder
{
    public string Vehicle { get; set; } = "";
    public string Job { get; set; } = "";
    public bool FollowUp { get; set; }
}
```